Last week the team behind a pub-quiz host app rewrote the agent's standing instructions. A player now complains about one game, and the developer needs to know whether it ran with the old wording or the new. He opens the game's final turn in the trace and finds no instructions there.

For a Claude Managed Agents session traced with OpenTelemetry, the system prompt is in `gen_ai.system_instructions` on a thread's first turn span. It requires the Full content mode, because the default Metadata only mode omits prompts and responses.

He groups spans by `gen_ai.conversation.id`, which holds the session thread ID, and sorts them by start time. The earliest `anthropic.session.turn` span is the thread's first turn, and its `gen_ai.system_instructions` attribute shows the wording that the game used.